**Validity period of Claude Academy completion badges**

Claude Academy completion badges have no expiry. A badge records that the learner completed the course in the form it had when they took it, and the badge's verification page shows the issue date. The release of new Claude versions brings no required re-certification. If a course is substantially updated, learners are welcome to take it again, but that is their choice.